A coding agent may run the `ant` CLI to sync Claude Managed Agents files, see a printed plan, and find that nothing was created. This is the expected result without a terminal: `ant apply` shows what it would do and then exits. The agent should present the output of `ant apply --dry-run -v` for those files to the user and wait for consent, since the decision to apply belongs to that person. Once consent is given, the changes are applied by rerunning the command with `--yes`.